A translation agency is bringing up a second Kubernetes cluster that should serve the same glossary MCP server to claude.ai as the first one does. The Owner's cursor is already on the button that would start everything from scratch.

That click isn't needed. In Claude Enterprise, an MCP tunnel that already exists can have a further install. The Owner skips the **Create tunnel** step and opens the existing tunnel's page under **Organization settings > Tunnels**. Under **Connect tokens**, the Owner clicks **Create connect token** and names the new token for this install, for example after the second cluster.

The usual care applies. The token is shown once, its expiry date should be recorded, and any tunnel client that connects with it can receive any request for the tunnel. The new install reuses the same tunnel ID and domain.